**Q: Our vendor has an MCP, but our plan doesn't include it. What would the custom-connector skill in Claude for Manufacturing do with that? And what if the license has no API access?**

The skill covers both cases. Where a vendor MCP exists but the customer's plan tier excludes it, Claude is told to say what the upgrade unlocks, so the customer can price the trade-off, and then to drop to the next viable tier of the skill's seven-tier access ladder. Where the license excludes API access, the options are Tier 4 (a read-only database view), Tier 5 (a Zapier bridge) or Tier 7 (a scheduled export), and Claude should also say what an API license would buy.